**Equivalent forms in exact and substring grading**

Accepting equivalent forms means that an exact-match or substring grader holds a small set of acceptable versions of the expected answer instead of one string. It is one of two remedies for an overly rigid grader in a Claude eval; the other is normalising both the model output and the expected answer before comparing. Both address the same mismatches: `4` vs `4.0`, thousands separators, units, casing, whitespace, markdown fences and a sentence wrapped around the answer.